**I don't enjoy being grilled, so I picked explain-to-me. That mode of the claude-for-legal case-brief skill writes the brief and explains it to me, right?**

It doesn't. Explain-to-me mode in the law-student plugin's case-brief skill uses the same scaffolded workflow as drill-me mode, the one that demands the holding first, but in a softer tone. It walks you through each section and offers structural prompts such as "a good holding is one sentence, yes/no + the rule". It still waits for you to write the content. The skill defines the mode as "explain what a good brief looks like, and guide me through writing mine", and says outright that it does not mean "write the brief for me."